Room left in an organization's standard rate limits says nothing about how much faster-speed traffic the Claude API will accept. Requests sent with `speed: "fast"` count against a separate allowance, and when it is exceeded the client receives a `429` whose `retry-after` header indicates when to expect capacity. That allowance is the dedicated fast mode rate limit. For Claude Models on Google Cloud (Google managed), Google Cloud is the party that manages quotas and rate limits.